**Q: I linked my personal Microsoft account to Claude and asked it to set an out-of-office reply and find a slot when my friend is free. Neither worked. What's missing?**

Both features fall outside what a personal account offers in the Microsoft 365 connector. A personal Microsoft account, which you can connect on Free, Pro, Max, and Ultra plans, covers Outlook and OneDrive but doesn't include:

* SharePoint
* Teams
* Meeting transcripts
* Mail filters
* Automatic replies
* Shared mailboxes or calendars
* Finding times when other people are free

Claude can still search your own email and calendar, manage calendar events, and send invitations to attendees, so it could create an event and invite your friend at a time you choose.